Claude Duet is a new app from Anthropic in which Claude acts as a proactive agent. Anthropic's Claude changelog announced it on October 21, 2026, in an entry labeled Beta and titled "Claude Duet is now available as a research preview." As the changelog described the app, Claude brings users what needs their attention, does the tasks they hand it, and keeps going after they step away.